**Q: What JSON does a Claude Code Stop hook get?**

A `Stop` hook, which runs once the main agent finishes responding, receives the common input fields plus four event-specific ones: `stop_hook_active`, `last_assistant_message`, `background_tasks`, and `session_crons`. The `hook_event_name` value is `"Stop"`. Command hooks read this JSON on stdin, and HTTP hooks get it as the POST body.

```json
{
  "session_id": "abc123",
  "transcript_path": "~/.claude/projects/.../00893aaf-19fa-41d2-8238-13269b9b3ca0.jsonl",
  "cwd": "/Users/...",
  "permission_mode": "default",
  "hook_event_name": "Stop",
  "stop_hook_active": true,
  "last_assistant_message": "I've completed the refactoring. Here's a summary...",
  "background_tasks": [],
  "session_crons": []
}
```

The two arrays are empty here because nothing is in flight or scheduled. Both appear when the task registry is reachable.